ZDR, short for zero data retention, affects both ways of reaching a local session (one on a user's machine) through the Compliance API for Claude Enterprise organizations. When ZDR is in effect for the session, list results exclude it. Requesting it directly does not work either, because the retrieve endpoint and the messages endpoint each answer with 404 for that session.